**The advisor tool with async tools**

The advisor tool is supported in Claude Messages API requests that use async tools, the feature where a slow call is answered with `status: "running"` and its result is sent later. One condition applies to the advisor's `model`: it must support async tools if the request has the wait tool, a running result, or a late result. If it doesn't, the request returns a 400 error.